**The `Authorization` header for raw HTTP on Anthropic-managed Google Cloud**

`Authorization: Bearer <Google access token>` authenticates raw HTTP requests, those sent without an SDK client, to Claude Models on Google Cloud (Anthropic managed). Two headers must be left off such requests: `x-api-key` and `anthropic-workspace-id`. The workspace header has no role here, since the Anthropic workspace ID is already part of the request URL.

```http
Authorization: Bearer <Google access token>
```